After a connection to a plugin's stdio MCP server fails, Claude Code holds off starting that server when the failure is under 15 minutes old. The original connection error is replaced while this applies, so the underlying cause shows up only if a new attempt fails, at which point Claude Code reports that attempt's error. Until then, you see:

```text
Skipping connection (recent failure cached; retries automatically in 15 min, or edit the plugin config to retry now)
```